**Requires review: a Publishing value in Claude organizations**

**Requires review** is one of three values of the **Publishing** setting, which Claude Team and Enterprise organizations find under **Policy** in **Organization settings**. With this value chosen, a member who wants to publish a plugin submits it for review. Nothing from that submission reaches other members until a reviewer approves the request. The setting covers skills as well as plugins.